**Q: I thought "service tiers" was how you bill Claude usage to your end customers. Have I got that wrong?**

You have the wrong feature. Service tiers, a Claude Platform feature, concern capacity: they let a request use your organization's Priority Tier capacity.

The feature you are describing is linked billing, part of the Messages API. With linked billing, your customers pay for the Claude usage in your product through their own Claude organization. A note-taking app that drafts summaries with Claude, for instance, could use it so that each customer's Claude organization pays for that customer's usage.